Cache hits that come and go, although nobody edited a tool definition, can point to unstable ordering. If application code gathers its tools by iterating a Python `set`, for example, the order can differ between Claude API requests. A new order alters the very beginning of the prefix that the prompt cache matches, and the entire cache is invalidated. The remedy is to serialize `tools` deterministically: sort the definitions by name before each request goes out.